Three launches is the most times Claude Code shows its invitation to try fullscreen rendering (a research preview), whether or not you respond, and picking **Not now** retires it on that machine right away. This startup dialog can appear for people who open in the classic renderer with no `tui` setting saved. Saying yes triggers a relaunch equivalent to `/tui fullscreen` that keeps the same session state, and Claude Code waits for the new session to start successfully before saving the setting.